**Worked example: three bids that cannot be compared**

The `bid-comparability.md` reference of the supplier-quote-request skill, part of the Claude for Manufacturing plugin, illustrates its case with three replies to one request.

| Supplier | What they sent |
|---|---|
| A | $4.10 per piece, tooling included, 6 weeks |
| B | $3,180 per lot of 1,000, tooling quoted separately at $8,500, "8–10 weeks ARO" |
| C | $3.85/pc at 1,000 and $3.40 at 5,000, tooling amortized over the first order, freight collect |

A buyer holding these spends an afternoon normalising them and guessing at gaps, and the result is partly that buyer's reconstruction. The reference's remedy is to specify the response format up front so the comparison is honest. Four of its requirements address the differences visible here.

*Price.* A gives one figure, B a lot price and C two breaks. The request should demand a unit price at each stated quantity, one line per break asked for, with no average or blended rate.

*Tooling.* Only B shows it separately. Tooling and NRE (non-recurring engineering) must never be folded into the piece price: a supplier burying $8,500 of tooling in the unit price at 1,000 looks expensive at 1,000 and cheap at 10,000, and the buyer cannot see why.

*Lead time.* A's "6 weeks" has no starting point. Lead time should be split into first article and production and counted from a named event, such as receipt of order or receipt of tooling approval.

*Freight.* Only C mentions it. The request should state the Incoterms or freight basis, packaging and payment terms that every bid assumes. Otherwise one bid is delivered and another ex-works, and nobody sees the difference until the invoice.